**Code review: a retry loop around Claude Tag Create Bundle**

A teammate submitted this shell script, which creates a Claude Tag Bundle (a named set of access for Claude in a Slack channel or workspace) through the beta Create Bundle endpoint:

```bash
for attempt in 1 2 3; do
  curl --fail --max-time 10 \
    https://api.anthropic.com/v1/organizations/claude_tag/bundles \
    -H 'Content-Type: application/json' \
    -H 'anthropic-version: 2026-10-21' \
    -H 'anthropic-beta: experimental-claude-tag-2026-10-21' \
    -H "Authorization: Bearer $ANTHROPIC_API_KEY" \
    -d '{"display_name": "Support"}' && break
done
```

**Blind retries can create duplicates.** The Claude Tag API allows two Bundles with the same `display_name`, so a repeated request makes a second Bundle. If the first attempt created the Bundle and then timed out, this loop leaves two Bundles named "Support". After a timeout or a 5xx error, the script should wait briefly, list the Bundles, and resend only if the Bundle is missing. Cleanup matters here as well, because a Bundle can be deleted only in claude.ai.

**Duplicates use up the limit.** Once the organization has 400 or more Bundles, the request returns HTTP 400 with the code `bundle_limit_exceeded`. The loop repeats the call after that error too, which does not help.

**The script ignores the error code.** The endpoint puts its specific code in `error.details.error_code` in the response body. HTTP 400 alone is ambiguous, since several of the endpoint's codes share that status. The script should save the body and read the code, and it should also expect the general HTTP errors that any method can return.

The URL, headers and body are correct as written.